Timing matters when an interrupt reaches a Claude Managed Agents session during an approval. Say a custom tool call is waiting on a person, the interrupt closes the call, and the person then chooses to allow it. In one Python pattern the tool runs even though its call is already closed; that pattern is the simple streaming loop, which processes `agent.custom_tool_use` events straight from the stream. The other pattern, the reference custom tool loop, deals with an interrupt that closes a call before its tool starts, and it suits clients with real users whose calls can need approval.